Whatever Terraform provider a user installs runs with that user's credentials. This makes an imitation of Anthropic's provider a real risk, and a near-match in the name is no reason to accept it. When reviewing a configuration that manages Anthropic resources, compare the provider address to the single official one, which belongs to a beta provider and has an "s" on the namespace:

```hcl
source = "anthropics/anthropic"
```